A test engineer has a detailed set of testing conventions saved for Claude Code. In her main conversation, Claude seems to start out knowing only a one-line summary of them. A delegated helper that a colleague configured begins its work with the entire text already present. She suspects that one of the two setups is broken.

Both behave as designed, because Claude Code loads skills differently in the two places. In a regular session, skill descriptions are loaded into context so that Claude knows what's available, and the full content loads only when the skill is invoked. Subagents with preloaded skills get the full skill content injected at startup. To bring the complete conventions into her main session, she types `/skill-name` with her skill's name, or lets Claude load the skill when it is relevant.